# Code review: permission policies on the built-in toolset

This Python tool definition is for an agent on Claude Managed Agents (beta). Each tool's `permission_policy` decides how the server treats a call: `always_allow` allows it, `always_ask` holds it for approval, and `auto` has the server evaluate it.

```python
tools = [
    {
        "type": "agent_toolset_20260401",
        "default_config": {"enabled": False, "permission_policy": {"type": "always_allow"}},
        "configs": [
            {"name": "grep", "enabled": True, "permission_policy": {"type": "always_ask"}},
            {"name": "bash", "enabled": True, "permission_policy": {"type": "always_allow"}},
            {"name": "web_fetch", "enabled": True, "permission_policy": {"type": "always_allow"}},
            {"name": "web_search", "enabled": True, "permission_policy": {"type": "always_allow"}},
        ],
    }
]
```

**General comment.** The recommended baseline is `auto` on most tools. Move a tool to `always_ask` when its changes outside the sandbox cannot be undone, or when relayed end-user text or tool-result text should not be enough to run it.

**`grep`.** Change this to `always_allow`. Like `read` and `glob`, it reads sandbox files and changes nothing.

**`bash`.** The value `always_allow` is the toolset's own default, and it runs every call with no approval. Use `auto`, as for `write` and `edit`. Any of those three gets `always_ask` if its outside changes are irreversible, and `bash` also gets it if the application relays end-user text.

**`web_fetch`.** Switch to `auto`, since a fetched URL can carry data to the site it points to. Also set `allowed_domains` to the sites the agent needs.

**`web_search`.** `always_allow` is fine unless the agent handles data you would not want in a search query, in which case use `always_ask`. An `allowed_domains` list here restricts where results come from and leaves the query's contents unrestricted.

**Outside this file.** A domain list on `web_fetch` puts no limit on `bash`. Set the environment's `networking.type` to `limited` too, with only the hosts the agent needs.